Jun builds websites as a freelancer and watches his Claude usage closely. He would like Claude Code to check its own work for vulnerabilities, but he suspects he needs a bigger plan and fears that every file edit will cost extra.

The security-guidance plugin for Claude Code is available on all plans, so no upgrade is needed. Its cost depends on the layer. The per-edit pattern check is a deterministic string match on edited content. It makes no model call and adds no cost, however many edits Claude makes.

The two other layers do cost something. The end-of-turn review examines the diff after each of Claude's responses, and the commit review examines commits and pushes that Claude makes through its Bash tool. Each spends additional model usage that counts toward Jun's usage like any other Claude request.